**Q: I found an older project on the Claude Agent SDK for TypeScript with the string `'context-1m-2025-08-07'` in its config. What is it for?**

It identifies a beta feature. Version 0.1.58 of the Claude Agent SDK for TypeScript added the `betas` option for enabling beta features, and `'context-1m-2025-08-07'` was the value that the option supported in that release. It enabled a 1M token context window on Sonnet 4 and Sonnet 4.5.

Two conditions came with it. The larger window was a beta feature that had to be enabled through `betas`, and the 0.1.58 release named only those two models, Sonnet 4 and Sonnet 4.5, for it. The project you found was most likely opting into that context window.